`AnthropicSelfHostedEnvironmentAccess` is a managed policy for Claude Platform on AWS, the offering that provides the Claude API on Anthropic-managed infrastructure with AWS billing and IAM authentication. The policy was announced on May 29, 2026 along with new IAM actions. On that date, three Claude Managed Agents features became available on Claude Platform on AWS: webhooks, multiagent orchestration, and self-hosted sandboxes.